**How do I stop a Claude Managed Agents session from running up an open-ended bill?**

Pass the optional `budget` object in the request that creates the session. In Claude Managed Agents (beta, header `managed-agents-2026-04-01`), a session is an agent instance running within an environment, and its budget acts as a hard ceiling on list cost. List cost is the figure the platform gets by pricing everything the session consumes at public list rates. The platform keeps a running total of that figure, and once the total reaches the budget's `max_list_cost`, the session issues no new model requests. The limit's `amount` is given in US cents as a string, so `"500"` sets a $5 ceiling.